**`getSessionInfo()` in the TypeScript Agent SDK**

`getSessionInfo()` reads the metadata of a single session, identified by its UUID, without scanning the full project directory. It is part of the TypeScript Agent SDK. The promise resolves to an `SDKSessionInfo` record, or to `undefined` if the session is not found. `sessionId` is required. `options.dir` gives the project directory path, and when it is omitted the function searches all project directories.

```typescript
function getSessionInfo(
  sessionId: string,
  options?: GetSessionInfoOptions
): Promise<SDKSessionInfo | undefined>;
```